The beta Claude Tag List Slack Channels endpoint of the Claude API can be called with curl as shown below. The command sets the `anthropic-version` and `anthropic-beta` headers and passes the API key as a bearer token. The `-G` flag makes curl send the `-d` value as a query parameter. The text after `slack_workspace_id=` is a placeholder for Slack's identifier of the workspace.

```bash
curl -G https://api.anthropic.com/v1/organizations/claude_tag/slack_channels \
    -H 'anthropic-version: 2026-10-21' \
    -H 'anthropic-beta: experimental-claude-tag-2026-10-21' \
    -H "Authorization: Bearer $ANTHROPIC_API_KEY" \
    -d 'slack_workspace_id=slack_workspace_id'
```